A product counsel at a software company has just installed Anthropic's regulatory-legal plugin from the claude-for-legal repository. A colleague forwards him a summary of an amended rule, and he wonders which of the plugin's tools takes it and what he is supposed to type.

The fit is the policy-diff skill. Its description says to use it when a regulation has changed and someone needs to know which policies it touches and what the gap is. It also applies when the user says "diff this reg against our policies", "which policy does this affect" or "gap analysis". A further route needs no phrase from him: another skill, reg-feed-watcher, can hand off a material item. The argument hint tells him what to supply:

```
[reg name, or paste reg text/summary]
```

He can therefore name the regulation or paste the forwarded summary.